Promotion to incumbent moves c*, the cost bar in the model × effort walk over Claude model tiers and effort levels, so one lucky run must not trigger it. A cell whose margin over the quality floor lies inside the noise bar (the spread of baseline repeats) gets a second run first, n >= 2. A false pass prunes the true winner, and the final confirm exposes it only after the pruned cells are gone. One measured winner scored 11 of 20, then 6 of 20 on the identical configuration.